A retail analytics team created a dedicated certificate authority for its connection to Claude Enterprise and deployed with Argo CD. The first sync has finished, and the developer is ready to call the job done.

One step remains when an MCP tunnel uses the **Your own CA** option on Argo CD. In that option the team supplies the CA to the stack's setup component through the `tunnel-ca` Secret. After the first sync, the developer sets `setup.skip: true` in the chart values, which live under `helm.valuesObject` in the `source` block, and syncs again.

Skipping this carries a delayed risk: without that value, later setup runs on Argo CD can give running pods a certificate that the tunnel doesn't trust. After the second sync, the developer continues once the pods are Ready.